**Rebuilding the cited passage from my own copy**

*I keep the original text blocks. How do I use a citation's start and end numbers to pull out the right ones? Python, Claude Messages API.*

Treat them as a normal Python slice over the search result's `content` array. In a `search_result_location` citation, `start_block_index` is the 0-based position of the first cited block, and `end_block_index` is exclusive, so it points one past the last. The citation's `cited_text` is the text of exactly those blocks, concatenated.

```python
content = [
    {"type": "text", "text": "Authentication: All API requests require an API key."},
    {"type": "text", "text": "Rate Limits: The API allows 1000 requests per hour per key."},
    {"type": "text", "text": "Error Handling: The API returns standard HTTP status codes."},
]
start_block_index, end_block_index = 1, 2
cited = content[start_block_index:end_block_index]  # second block only
```

The end is always greater than the start.